**Q: The code Claude Code produced was correct, no complaints there. But it took ages, burned a lot of tokens and kept asking me for permission. Should I be adding more project context?**

Probably not, since added context addresses a different symptom. When Claude Code gets a task right but uses more time, tokens or permission prompts than the task was worth, the fix is to change a default.

The other common symptoms have their own fixes. If Claude built the wrong thing or keeps rediscovering a fact, tell it what it can't see in the repo. If it declared the work finished too early, give it a check to run. If it broke a rule that has no exceptions, enforce that rule through configuration.